A teacher who asks for a differentiated math lesson without saying which tiers to use should get one question back from Claude, not a series of them. That question confirms whether below, at and above grade-level tiers are the right three, asks about specific learner needs, and explains that UDL defaults, meaning sentence stems and vocabulary support across all tiers, will apply if none are given. The instruction is rule R8 (Scope and defaults) in the math reference of the `k12-lesson-differentiation` skill, published in anthropics/k12-teacher-skills on GitHub.